Chrome extension management, meaning the IT controls an organization uses to decide who can install browser extensions, is already in place at most Enterprise organizations. Those existing controls can be applied to Claude in Chrome, the extension that lets Claude read, click, and navigate websites. During a pilot phase, an admin can use them to limit which employees are able to install the extension before it is rolled out more broadly.